After a request to the beta Claude Tag API has set a Slack channel up, something else may change that channel or remove it. The request then ends with status 409, and no part of the `settings` it carried has been saved. The API labels this outcome `slack_channel_set_up_settings_conflict`, with details of type `BetaSlackChannelSetUpSettingsConflictErrorDetails`.